Priya maintains a build system, and she runs Claude Code's commands inside its sandbox. Her difficulty is that she wants only half of what the sandbox does. She has no use for isolating the filesystem on this project, but she still wants control over the network traffic that leaves those commands.

Claude Code 2.1.216 added a setting for this case:

```
sandbox.filesystem.disabled
```

The setting skips filesystem isolation while keeping network egress control, where egress means outbound network traffic. The two protections are therefore separable from 2.1.216: Priya can drop the file restrictions and leave the outbound network control in place. She should be clear about the trade, because with the setting in use the filesystem isolation is skipped and only the network side of the pair remains.